FDA-Clinical-Protocol-Template.md, the NIH/FDA protocol template in the anthropics/healthcare clinical-trial-protocol skill, names what needs Institutional Review Board (IRB) approval before a trial begins. According to its Section 10.1.1, the investigator should have the IRB's written approval for the protocol, for the written informed consent form(s), and for any other written information to be provided to the participants.